Moving a US-only Claude workload from the first-party Claude API to Microsoft Foundry leaves the multiplier for US inference the same, at 1.1x. The mechanism differs: `inference_geo`, the Claude API's request parameter for inference location, doesn't apply on Claude in Microsoft Foundry. For deployments hosted on Azure, both US-only inference and the 1.1x price come with the deployment type named US Data Zone Standard.